A custom classifier in Claude Approvals, such as `repo/change_risk`, has a limit on fresh answers for an unchanged diff. Once it has given three answers on the same diff, rerunning it with `@claude approvals rerun <classifier>` normally makes it repeat its last answer. To let the classifier run again, push a commit that changes the pull request's diff.